When does a Claude Managed Agents (beta) session refuse new work? It does so while a call waits on the client and while the session is paused at its budget, reported as `stop_reason: requires_action` and `budget_reached`. Those states take only settle events, such as `user.custom_tool_result` or `user.tool_confirmation`, with one easing: a session using async tools usually accepts a `user.message` during `requires_action`. Any other moment is fine for enqueueing events, and the SDK method for it is `client.beta.sessions.events.send()`.